**The procedure named "Run setup with a new token"**

In Claude Enterprise, this MCP tunnel repair swaps out a setup token that is absent or that setup failed with. It has four stages. An Owner (Owner or Primary Owner) creates a setup token for that tunnel under **Setup tokens**. Helm installs store it, while Docker Compose skips storage because setup prompts for the token. Setup runs next, and once it passes, the token is revoked. A new token that fails in the same manner is a case for your Anthropic account team. Research preview tunnels in claude.ai need release 3.0.0 or later for these steps.